**Server-side and client-side fallbacks in the Anthropic TypeScript SDK**

Server-side fallbacks on refusal became supported in version 0.103.0 of the Anthropic TypeScript SDK on 2026-06-09, alongside the models `claude-mythos-5` and `claude-fable-5`. The client-side fallbacks middleware shipped in that release too, intended for API providers that do not support server-side fallbacks. Version 0.115.0, released on 2026-07-24, extended both: it expanded the client-side fallback credit token types and added a default option for server-side fallbacks.